Farah handles tooling costs at a company on Claude for Enterprise. She has heard that the project instructions her developers give Claude Code accompany every request, and she wants to know whether the company pays full price for that text each time.

It does not, because Claude Code applies Anthropic's prompt caching to `CLAUDE.md`, the markdown file holding those instructions. For Claude for Enterprise customers, the first request in a session pays the full input-token price for the file. Later requests made within roughly five minutes of each other hit the cache and are billed at the much lower cache-read rate.

One condition matters for her estimates. The cache is content-addressed, meaning it is tied to the file's exact content. Any change to `CLAUDE.md` invalidates it, and the next request pays the full input-token price again.